**Beginner question: I want Claude's meeting recaps in a plain layout my team already uses, with a title line, decisions and owners. Do I have to convert it to XML first?**

No conversion is needed. A prompt can express the output format as JSON, as XML or as a custom template of your own. What counts is precision: defining the format exactly is how you get Claude to follow every formatting element you require.

```text User
Summarize these meeting notes in this format:

TITLE: meeting name
DECISIONS:
- one decision per line
OWNERS:
- name: task
```

If a program later needs the recap as JSON that follows a schema, switch to structured outputs, unless you need more flexibility than a schema allows.